Who opens the connection is a useful thing to settle before wiring an MCP server into a Go application on the Claude API. If the application starts the session, for instance by launching a command named `mcp-server`, the Go SDK's `mcp` package wraps that session's tools for the beta tool runner. A remote server within reach of the API is another case, and the feature to check for it is the MCP Connector.